`claude_meetings_reply_limit_guests` is a Claude Compliance API update type that records a change to the limit on how replies from members' connectors post in meetings with other external guests. It is returned by `GET /v1/compliance/activities` in the `updates` array of a `ClaudeOrganizationSettingsUpdated` activity. The optional fields `current_value` and `previous_value` accept `"members_choose"`, `"never_post"`, `"require_review"`, `"unspecified"` or null. When `previous_value` is null, the setting had not been set for the organization, so the default applied.

```json
{
  "type": "claude_meetings_reply_limit_guests",
  "current_value": "never_post",
  "previous_value": "members_choose"
}
```